To look up a condition, a drug or a lab in standardized medical vocabularies and obtain a patient count for a concept, a Claude user can turn to a marketplace plugin built on a clinico-genomic research dataset. The counts are privacy-protected and are available for any concept, and the listing says small groups are suppressed. These vocabulary searches and counts are features of the Helix GenoSphere plugin for Claude.